**Getting the actual text out of C# stream events**

*I have an `await foreach` loop running over a Claude API stream in C#, but I can't see where the words are. How do I write them to the console as they come in?*

Two checks get you there. In the Claude API C# SDK, each item is a `RawMessageStreamEvent`. First ask whether it is a content block delta, meaning an incremental update to a piece of content, using `TryPickContentBlockDelta`. Next ask whether that delta holds text, using `delta.Delta.TryPickText`. The string is in `text.Text`:

```csharp
await foreach (RawMessageStreamEvent streamEvent in client.Messages.CreateStreaming(parameters))
{
    if (streamEvent.TryPickContentBlockDelta(out var delta) &&
        delta.Delta.TryPickText(out var text))
    {
        Console.Write(text.Text);
    }
}
```

Events that fail either check are skipped by the `if`.